**If Claude declines a question in my TypeScript MCP chatbot, won't that question get resent with every follow-up, since the whole history goes along?**

It would if you kept it, so remove it. The TypeScript client in the Model Context Protocol (MCP) "Build an MCP client" tutorial (TypeScript MCP SDK 2.0.0 or higher) saves the history's length before adding the query. When a Messages API response has `stop_reason === "refusal"`, it cuts `this.messages` back to that length, tells the user, and ends the loop:

```typescript
const historyLength = this.messages.length;
this.messages.push({ role: "user", content: query });

// inside the query loop, after each response:
if (response.stop_reason === "refusal") {
  this.messages.length = historyLength;
  finalText.push("[The model declined to answer; the query is not kept in history]");
  break;
}
```

`finalText` collects the output shown to the user. The reset removes the refused query and anything added to the history after it.